`zp-make-call` and `zp-save-log-event` each anchor a scenario in `build-zoom-phone-integration`, the Zoom Phone skill in the partner-built Zoom plugin of Anthropic's knowledge-work-plugins repository. Click-to-call from an account or contact table goes through `zp-make-call`. A call disposition workflow uses `zp-save-log-event` along with a custom notes page. A third scenario is a CRM softphone pane built on Smart Embed, the iframe-plus-postMessage surface, with contact search/match callbacks.